Whether a round's questions go to an ordinary worker or a deep one depends purely on the round number. Before the round called ESC_ROUND, every wave of workers and every re-run launches `math-proof-worker`; in ESC_ROUND and each round after it, the type is `math-proof-worker-deep`. An orchestrator that thinks the attempt is going well or badly may not switch types on that basis. Judging is always done by `math-proof-judge`. This schedule governs `/math-proof:siege`, the multi-agent skill in the math-proof plugin for Claude Code.